A memory store in Claude Managed Agents is a collection of small text documents that belongs to a workspace and persists across sessions. The feature is in public beta. It exists because sessions are isolated by default: whatever an agent learned in one session is not visible to it in the next. Documents kept in a memory store outlive the session that wrote them, so a later session that has the same store attached can read them.